**My PDFs sit on disk under names like `tmp_8841`. How do I tell Claude's upload call the real filename and that it's a PDF?**

Give the Files API a three-part tuple, `(filename, content, content_type)`, as the `file` argument. In the `anthropic` Python SDK (0.124.0 or later, no beta header):

```python
import anthropic

client = anthropic.Anthropic()
uploaded = client.files.upload(
    file=("report.pdf", open("tmp_8841", "rb"), "application/pdf"),
)
```

The first item is the filename you want to state, the second is the content (here a file opened in binary mode), and the third is the content type. When you don't need to spell those out, `file` also takes an open binary file object by itself, or a `pathlib.Path` or other `PathLike` that the SDK reads for you.